**Will a background job touch my open files?**

Nadia is editing a research lab's analysis code while a Claude Code job runs in the background on the same repository. She worries it will change files under her hands, and she has been making a manual backup copy before each run.

Claude Code's `worktree.bgIsolation` setting chooses how background sessions isolate their file edits. Under the default, `"worktree"`, Claude Code blocks the `Edit` and `Write` tools under the session's current directory in the main checkout until the session calls the `EnterWorktree` tool. The other value, `"none"`, lets background jobs edit the working copy directly.

One exception matters for Nadia. If she moves a session to the background herself with `←` or `/background`, that session edits files in place whatever the key says. The default block does not protect her main checkout from a session she sent to the background that way.